Out of caution, a genealogy research helper restarts the whole chat whenever it needs to opt into a beta capability, because its developer fears that a new request header invalidates cached input.

Anthropic's measurements on the Claude API show the prompt cache survived. On October 21, 2026, a test sent a beta header for the first time mid-conversation, as a first per-message effort change may do. That request read everything the previous request had cached in all 54 trials. A system message sent with no beta header did the same in all 15 trials.

The test covered 5,000-token conversations on Claude Fable 5.1, Claude Opus 5.5, Claude Sonnet 5.5, and Claude Haiku 5.5, plus 100,000-token conversations on all but Claude Fable 5.1, all with one-word replies. The helper can keep its conversation and add the header when first needed.